**Reporting a feed check with nothing above FYI**

Some regulatory feed checks turn up no always-material or review-worthy items, only entries at the lowest reported tier, FYI. Such a run is summed up with the FYI count in a short statement: "All quiet. [N] FYI items, nothing needing attention." Claude takes this wording from `reg-feed-watcher`, the skill that checks feeds and filters them by materiality in the regulatory-legal plugin of Anthropic's claude-for-legal GitHub repository.